An online bike shop uses an agent to check competitor prices every hour. Some checks arrive late and others never happen, yet the run history shows no error at all.

The hourly job is a scheduled deployment in self-hosted Claude Managed Agents, meaning that the shop's own server starts sessions on a schedule. When its runs report no error, two causes are worth checking.

The first is that the servers were busy or down, which produces late and skipped runs. That matches the shop's pattern of delays and gaps, so the developer should look at whether the servers were loaded or offline at those times.

The second is that the server uses your own authorization service. Schedules don't run on such a server, so a team that has that setup should not expect scheduled deployments to start sessions there.